The export function in a veterinary reference app turns every value into a string, stamps records with Unix time and appends an `exported_by` key. A developer wants to reuse it for reporting to Anthropic on flagged messages.

All three habits are wrong for a response file, the JSON answer to a Safety Case (Anthropic's request to investigate messages) in Enterprise Frontier Safeguards (beta). Four fields are required: `schema_version`, `case_id`, `submitted_at` and `determination`. Only `policy_categories` and `verdicts` may join them, so `exported_by` has to go. For `schema_version`, the number `1` is the only accepted value, which rules out the string `"1"`. For `submitted_at`, send the time of the response in ISO 8601 with an offset, such as `Z`.

```json
{
  "schema_version": 1,
  "case_id": "rvc_01Hq3Zt8KpWv5NcR2yLbXs7D",
  "submitted_at": "2026-11-25T16:02:10Z",
  "determination": "no_violation"
}
```

Anthropic gives no notice when a file is invalid.